The approve endpoint of the Claude Enterprise Spend Limits API, `POST /v1/organizations/spend_limit_increase_requests/{id}/approve`, resolves a member's pending request for a higher limit. It writes the same per-user spend limit row as `POST /v1/organizations/spend_limits`, the call that sets a limit directly. The two differ in their effect on the request: a direct set does not transition a pending request, so resolving one calls for the approve endpoint. Both need an Enterprise Admin API key with the `write:spend_limits` scope.